Eight placeholders cover the kinds of tool that one Anthropic plugin for marketing work connects to. Two concern analytics (`~~product analytics` and `~~marketing analytics`), two more carry the word marketing (`~~marketing automation` and `~~email marketing`), and the remaining four are `~~chat`, `~~design`, `~~knowledge base` and `~~SEO`. A placeholder refers to the tool a user has connected for that category. These eight are the connector categories of the marketing plugin in anthropics/knowledge-work-plugins.